Review by qualified financial professionals should come before any variance analysis is used in reporting, according to a warning that Anthropic placed in its finance plugin. The wording is: "This skill assists with variance analysis workflows but does not provide financial advice." That warning, marked Important, belongs to the plugin's variance-analysis skill in the GitHub repository anthropics/knowledge-work-plugins, and the call for professional review covers all analyses produced with it.